A tutoring company's chemistry assistant holds very long conversations with students. Once the early turns are condensed, the broad topics remain, but a student's exact lab measurements have disappeared.

The condensing is compaction on the Claude API, which replaces earlier conversation with a summary when input tokens pass a trigger. It is the `compact_20260112` edit under `context_management`; the Claude Cookbook's March 20, 2026 demo ran it with `compact-2026-01-12` among its betas. Compaction is lossy, but in a controlled way: the summarizer prompt, default or custom, determines what survives.

The developer's lever is therefore that prompt. Supplying a custom instructions string that asks for measurements and units to be preserved directs what the summary keeps. The wording must suit the workload, since instructions that work for a coding agent won't work for a research agent. The developer should test that specific figures make it through.